**Q: A colleague told me that in Anthropic's "The AI investment firm", Claude makes the valuation calls for fund finance. True?**

Your colleague is mistaken. Valuation calls stay with the team in Anthropic's guide, and so does the administrator. The seat in question is fund finance and treasury, one of three in the back office. Claude's work there consists of close prep, shadow NAV (net asset value) tie-outs and fee checks. The guide's chapter "The new operating model" draws this line throughout the firm: Claude can take on the routine work, and people focus on the decisions that need human input.